**Checklist, please: moving a Go service off Vertex AI and onto Claude Models on Google Cloud (Anthropic managed).**

Check data-location needs before anything else. The location stays `global` on this platform, so Vertex AI's regional and multi-region endpoints have no counterpart. US-only inference takes `inference_geo: "us"` on each request.

1. Complete the first-time setup and grant `roles/claude.user`.
2. Replace the `vertex` client with the beta `googlecloud` client.
3. Set the project and workspace ID, using `ANTHROPIC_GOOGLE_CLOUD_PROJECT` and `ANTHROPIC_GOOGLE_CLOUD_WORKSPACE_ID` or the `Project` and `WorkspaceID` fields.
4. In older model IDs, change the `@` before the date to a hyphen.

```go
import "github.com/anthropics/anthropic-sdk-go/v2/googlecloud"

client, err := googlecloud.NewClient(ctx, googlecloud.ClientConfig{})
```

Use a single module path for every import, because mixing `/v2` with the bare path doesn't compile.